Step 9.3, "Which coverage responds", in the fictional Acme Insurance manual of the desk_agent eval (Anthropic's claude-cookbooks repository) classifies the cause of loss under manual sections 1.1 or 1.2 to identify the responding coverage. It states that a parked vehicle struck by another vehicle is Collision. When the policy does not carry the coverage that responds, the verdict is DENY. The deductible subtracted later, in step 9.6, is the one belonging to that responding coverage.